Clio is one example of a broader practice at Anthropic: aggregated, privacy-preserving analysis of data. The practice has two aims. One is to gain insight into the real-world impacts of AI systems, and the other is to understand the usage patterns of Anthropic's products. While pursuing both, Anthropic maintains user privacy and the confidentiality of sensitive information, and Clio is a system that puts this approach to work.